**Q: There's a row in our Claude Tag Auto-join channels table that none of us remembers adding with the Add pattern button. Where could it have come from?**

Check whether someone created a channel rule on the **Channels** tab. In Claude Tag's admin settings for Slack, **Add pattern** isn't the only way a row reaches the **Auto-join channels** table: a rule added with **Add a channel rule…** on the **Channels** tab, under **Claude's access**, appears there as a row as well.

Be careful before deleting it. Removing a pattern row detaches any bundles on that row, along with the environment the pattern's rule sets. Editing the patterns or a row's bundles requires an Owner of your Claude organization.